**Q: Admin here. A developer without admin rights already paused a misbehaving agent on our self-hosted Claude Managed Agents server. Is there any point in me pausing it a second time?**

There is, if you want control over when it resumes. When an administrator pauses an agent that a non-administrator has already paused, ownership of the pause moves to the administrator. With the built-in roles, only an administrator can lift it from then on, so the developer can no longer unpause the agent.

Use the HTTP request, `POST $ANTHROPIC_BASE_URL/v1/agents/{agent_id}/pause`, because the console's **Pause agent** route is only for agents that aren't already paused or archived. Authenticate with your own single sign-on token, or with the server API key, which also counts as an administrator unless your single sign-on settings refuse it.